`anthropic-workspace-id` must be added to any code ported from Amazon Bedrock to Claude Platform on AWS. The header is required on inference and resource requests. It has no role on Bedrock, whether the code used `bedrock-mantle` or `bedrock-runtime`. Credentials may need attention in the same change: an integration that authenticates with an Amazon Bedrock API key needs a new Claude Platform on AWS API key, together with the IAM permissions to use that key.